**`ANTHROPIC_DEFAULT_MODEL`**

`ANTHROPIC_DEFAULT_MODEL` sets the model that new Claude Code sessions start on. It requires Claude Code v2.1.236 or later. The default starting model is otherwise built into each version and can change when developers upgrade, with no error to flag it. By setting this variable, an administrator of an LLM gateway deployment, in which the organization's own service forwards requests to a model provider, keeps the starting model constant across version upgrades.